**Which parts of their own bucket can my customer's team open and read?**

They hold the bucket under Enterprise Frontier Safeguards (EFS), so I figured they could read every object in it, our instructions included.

**Answer:** Holding the bucket doesn't make all of it readable. Your prompts and instructions in that customer's traffic are stored there encrypted, as Sealed Safety Data, and their team can't read that. Two other things are open to them: Transcripts, which are readable copies of prompts and responses, and Safety Cases. These show part of your text, so the encryption doesn't hide everything you wrote. A customer who holds the bucket and also sends requests might additionally infer text that you add to those requests, so keep secrets out of it.